**Where can Claude Fable 5.2 be called from? Just Anthropic's own API, or cloud providers too?**

Both. Claude Fable 5.2 is offered on six platforms in total. One is the Claude API itself, and the other five come through AWS, Google Cloud, and Microsoft:

- Claude API
- Amazon Bedrock (bedrock-runtime)
- Claude Platform on AWS
- Claude Models on Google Cloud (Google managed)
- Claude Models on Google Cloud (Anthropic managed)
- Microsoft Foundry

AWS and Google Cloud each appear twice. On AWS, Amazon Bedrock (bedrock-runtime) and Claude Platform on AWS are listed as separate platforms, and on Google Cloud the model is available in a Google managed version and an Anthropic managed version. Microsoft customers reach Claude Fable 5.2 through Microsoft Foundry.